Sun-hee builds a web page for a language school that talks to the school's login-protected Model Context Protocol (MCP) server directly from the browser. The server's owner added her site to the list of accepted origins, yet the browser still blocks her requests.

Accepting an origin on an MCP server means the server's `Origin` check doesn't reject requests from that site. It doesn't enable CORS (cross-origin resource sharing). MCP clients that run in a browser also need the server to have CORS middleware that does two things:

- It answers preflight requests before authentication.
- It exposes the `WWW-Authenticate` header.

That header carries the server's `401` and `403` challenges, which point clients to the Protected Resource Metadata document and name the scope they need. The owner should keep her origin in the accepted list and add the middleware.